# Worked Example: A First Move to `rbac_groups` Mode in Claude Code Managed Settings

A Claude Enterprise organization enabled for the Claude Code Managed Settings API beta has organization settings, no default settings, and no settings for any RBAC Group (role-based access control group). An administrator sends this body to `POST /v1/organizations/claude_code/managed_settings/configuration`, with the header `anthropic-beta: ce-claude-code-managed-settings-2026-10-06`:

```json
{"mode": {"type": "rbac_groups"}}
```

**Result.** Because neither group settings nor a default exist, the write that changes the mode also copies the organization settings into a new default. Priya, a developer in no listed group, now receives the default settings, which match what she had before.

**A week later.** The administrator edits the organization settings. Priya sees no difference: she receives the default, not the organization settings, and the copied default does not track later edits. If the default were cleared, she would receive no settings at all.

**Variation A: oversized settings.** Suppose the organization settings were over 1 MiB. The copy could not be made, so the request would return `400` and leave everything as it was. Setting the default settings first avoids the copy, and the same remedy applies to settings that are unreadable or not valid.

**Variation B: history limit reached.** Suppose the organization had reached its cap on stored versions of settings documents, reported as `settings_history_limit_exceeded` (400). Mode changes normally still work at that point, but this one would copy settings into a new default, which is the exception. Creating a default first is also refused, as are clearing it, creating or deleting group settings, and reordering. Nothing in the API or claude.ai lowers the count, so the administrator contacts support.